**Q: What does `clear_at_least` do, and why would I want Claude API context editing to skip a clear?**

Context editing removes old tool uses or thinking from a conversation, and each pass rewrites the cached conversation, which costs a cache write. A clear that frees only a sliver of context isn't worth that price. `clear_at_least` sets the minimum a clear must remove, so the clear is skipped unless it removes enough to justify the cache write.

Pair it with a trigger set high enough that clears stay infrequent. The pattern to aim for is a few large batches over the session, not a small clear on every turn. This tuning limits the cache cost, but context editing remains a way to make room in the context window, not a savings feature.